**Add certificate on the MCP tunnel detail page**

**Add certificate** is the Claude Console button that registers a CA certificate for an MCP tunnel on Claude Platform (research preview). It sits under **Certificates** on the tunnel detail page. In the manual Docker Compose install, upload `data/ca.crt` with **Choose file**, which accepts `.pem`, `.crt` and `.cer` files, or paste the certificate's contents. To print them for pasting:

```bash
cat data/ca.crt
```

After a certificate is registered, the **Needs certificate** badge next to the tunnel's name goes away.